**If I use on-demand compaction, does the whole conversation get flattened into a summary? I'd hate to lose the exact wording of the last few exchanges, or the model's thinking in them.**

You don't have to give those up. On-demand compaction in the Messages API (beta on the Claude API, header `compact-2026-09-04`) returns a signed `compaction` block that summarizes the messages you sent, and you can keep recent turns word for word after that summary. A later request then starts with the `compaction` block and continues with the turns you retained.

On models with preserved thinking, the thinking in those kept turns can stay valid.

Timing is also yours to decide. You choose when to compact by sending the top-level `compaction` parameter, and that request can run in the background.